The most recent knowledge in the current Claude lineup runs through Oct 2026, on Claude Sonnet 5.6 and Claude Opus 5.6. Claude Haiku 5.5 and Claude Fable 5.2 reach Jun 2026. Each of those dates serves for two measures. The broader range of data used is the training data cutoff, and the point through which knowledge is most extensive and dependable is the reliable knowledge cutoff.